# How to make scheduled-task tool approvals expire in Claude Desktop on 3P

When a scheduled task calls an MCP tool that has no `toolPolicy` entry (the administrator's per-tool rule for a managed server), the prompt can offer a standing approval. The Claude tab labels it **Allow for all scheduled runs**, and the Code tab labels it **Always allow**. After the user accepts, later runs of that task use the tool without asking. The managed-configuration key `mcpScheduledTaskApprovalLifetimeDays` puts a time limit on these approvals.

1. **Update devices first.** The key requires Claude Desktop 2.7032.0 or later. Add it once devices run that release.
2. **Pick a number of days.** Use a whole number from `1` to `3650`, comfortably longer than the gap between a task's runs.
3. **Set the key.** At `30`, the prompt shows **Allow for 30 days**. The count starts when the user chooses the option, and the task asks again when the time is up.
4. **Check the value.** Anything that isn't a whole number from `0` to `3650` is treated as `0`, where the option disappears and stored approvals go unused. An empty value counts as unset.

Setting the key changes its relationship to `mcpPersistentAlwaysAllowEnabled`. While the lifetime key is unset, which is the default, approvals never expire, but they are offered and used only while `mcpPersistentAlwaysAllowEnabled` is `true`. With `1` to `3650`, the option appears even when that key is `false`.

The same number governs how long a scheduled task in the Claude tab keeps its approval to delete files in a folder. Unset, that approval lasts 30 days. It is neither offered nor used at `0`, or while the key is unset and `mcpPersistentAlwaysAllowEnabled` is `false`.